# Decision guide: which Claude Desktop managed setting fits the need?

Administrators of third-party (3P) deployments of Claude Desktop control the app through managed configuration. Four settings added in June 2026 each answer a distinct question.

| Need | Setting | Added in |
|---|---|---|
| Let Claude search the web in a self-hosted deployment | `websearch` built-in tool | v1.15962.0 (2026-06-25) |
| Send unredacted content to an OTLP collector | `otlpContentCapture` | v1.15962.0 (2026-06-25) |
| Turn off Claude Code's bundled skills and workflows | `disableBundledSkills` | v1.15962.0 (2026-06-25) |
| Work with an identity provider that rejects `offline_access` | `omitOfflineAccess` | v1.17377.1 (2026-06-30) |

**Choose `websearch` when users need web results.** Admins configured Brave, Tavily, Exa or a custom endpoint in managed config, and the tool was then available in both the Cowork and Code tabs.

**Choose `otlpContentCapture` when telemetry must include the content itself.** An OTLP collector receives telemetry over the OpenTelemetry Protocol. The setting was opt-in and worked by category: user prompts, assistant responses, tool inputs, tool outputs, and raw API request/response bodies. Content in the selected categories was sent unredacted.

**Choose `disableBundledSkills` when the skills and workflows that come with Claude Code shouldn't be available.** It turned them off, `deep-research` being one example, on the device where the key was set.

**Choose `omitOfflineAccess` when sign-in fails on that scope.** It was an optional subfield of `inferenceVertexWorkforceOidc`, not a top-level key. Enabling it replaced silent refresh with a sign-in prompt every time the identity provider's token expired.